A publishing house has an automated editorial agent that reaches its private manuscript database through a Claude Platform workspace. Now the editors, who chat with Claude at claude.ai, ask for the same database tools. The developer assumes that the existing connection already covers them.

It does not. An MCP tunnel on Claude Platform, a research preview feature of the Claude API, connects a workspace to private Model Context Protocol (MCP) servers for use from Claude Managed Agents or the Messages API. Reaching those same servers from claude.ai takes a second, separate setup: an MCP tunnel in Claude Enterprise. That tunnel comes with its own network requirements and its own security model. The developer should keep the Claude Platform tunnel for the agent, set up a Claude Enterprise tunnel for the editors, and check its requirements independently instead of reusing the first tunnel's firewall plan.